**Attach and detach in agent view**

Attaching opens the full conversation of a background session listed in Claude Code's agent view. Press `Enter` or `→` on a row to attach, and the session takes over the terminal as a full interactive Claude Code session. Detaching reverses this: press `←` on an empty prompt to return to the table of sessions. Agent view, opened with `claude agents`, is in research preview, so these keys may change.